**Our support bot uses message threads, and whenever a customer steps away for ten minutes the next turn fails with a 404. How should the code recover?**

Message threads (a Messages API beta, header `message-threads-2026-08-12`) keep a conversation on the server only briefly: a thread expires 5 minutes after its last request. When the API can't continue one, the continue request returns a 404 with `error.details.error_code` set to `thread_not_found`, without giving a reason.

Recover by replaying. Take your own copy of the full conversation, add the customer's new message, include `system` and `tools`, and send it all as a new create request with this field:

```json
"thread": {"type": "create"}
```

Later turns continue from the new response's `id`. Threads are best-effort and expiry is only one cause of this 404, so keep the history on your side throughout.